A sample rate of 32000 Hz, signed 16-bit samples stored little-endian, and one channel (mono) or two (stereo): these properties describe uncompressed PCM audio as the Zoom Video SDK delivers it on Windows. The figures come from the audio format table of the Raw Audio Capture example, part of the Zoom plugin's video-sdk skill in Anthropic's knowledge-work-plugins repository.